"How to install and use the Claude for Small Business plugin" is a Claude Academy resource that covers four things: installing the plugin, seeing what is in it, customizing it for the business, and running a first task. A user who follows it to the end has the plugin tailored to their business and has already completed one task with it.